# How suffixes vary across Zoom User scopes

The Zoom plugin, a partner-built Claude plugin in the anthropics/knowledge-work-plugins repository, includes a reference file, `skills/oauth/references/granular-scopes.md`, that pairs Zoom API endpoints with their granular OAuth scopes. A granular scope is a colon-separated string such as `user:read:user:admin`. Many scopes appear in several variants: with no suffix, ending in `:admin`, or ending in `:master`.

The reference splits the Zoom User product into three endpoint groups, each with its own prefix. Divisions scopes begin with `division:`, Groups scopes with `group:` and Users scopes with `user:`.

Groups endpoints never list an unsuffixed scope. They appear as `:admin` and `:master` pairs, with one exception: "Add group admins" lists only `group:write:administrator:admin`.

Users endpoints are more varied. Most list all three variants. "Get a user" shows `user:read:user`, `user:read:user:admin` and `user:read:user:master`, and "Update a user" and "Delete a user" repeat the pattern with `user:update:user` and `user:delete:user`.

Four Users endpoints drop the unsuffixed form and list only `:admin` and `:master`: List users (`user:read:list_users`), Create users (`user:write:user`), Get user summary (`user:read:summary`) and Bulk update features for users (`user:write:feature`).

Another set drops `:master` instead and keeps the unsuffixed and `:admin` forms. It includes getting and updating presence status (`user:read:presence_status`, `user:update:presence_status`), checking a user email (`user:read:email`), checking a user's PM room (`user:read:pm_room`), and the two collaboration device endpoints (`user:read:list_collaboration_devices`, `user:read:collaboration_device`).